**Moving between pages of compliance activities**

Each response from the Claude Compliance API's `GET /v1/compliance/activities` supplies the values needed to step forward or back. To go forward, copy `last_id` from the most recent response into the `after_id` parameter. To go back, copy `first_id` into `before_id`. The direction is measured against whichever `order` the request uses. Store and resend the cursor exactly as received, without reading meaning into it, because the format can change unannounced. Continue until `has_more` is `false`, as a page may hold fewer than `limit` items.

```
GET /v1/compliance/activities?order=asc&after_id=<last_id>
```